A marketing manager at a chain of gyms has a list for the week. He wants an answer about membership numbers, a look at what his analysts have already made, a new dashboard for a regional meeting, and something that runs regularly without him starting it. He asks a colleague whether one addition to Claude could cover all four jobs.

She points him to Omni Analytics, a plugin in the Claude marketplace that works through Omni's semantic model. Its listing names four kinds of work, and they match his list. Users can ask questions about their business. They can explore the content their team already built. They can build new dashboards and custom apps. They can also set up schedules and routines. The plugin is added from its marketplace page with the "Add to Claude" link.